**Will the expensive model end up writing my whole codebase?**

*My coding agent generates long files. I worry that the advisor tool means paying top rates for all of it, so I lowered `max_tokens` on the request as a guard.*

The long files come from the executor, your faster main model, at its lower rate. That split is where the advisor tool (beta) saves money. The advisor model contributes guidance, typically 400 to 700 text tokens, or 1,400 to 1,800 tokens in total once thinking is counted.

Your guard covers the wrong model, though. On the Messages API, the top-level `max_tokens` limits executor output only. To cap the advisor, set `max_tokens` on the `advisor_20260301` tool definition. In Managed Agents, where `advisor` is set in the `multiagent` block, that option does not exist.